**Q: A colleague told me the Gleap plugin for Claude is just a connector, with nothing else bundled. Is that right?**

That's mistaken. The Gleap plugin in the Claude marketplace does include a connector, itself named Gleap, which connects to `mcp.gleap.ai`. Its listing also shows two skills, each built for a particular support task:

- `draft-support-reply` drafts a reply to a Gleap support ticket, grounded in the help center and the customer's history.
- `triage-inbox` triages the Gleap support inbox, groups what needs attention by theme, and proposes an assignment and priority for each ticket.

So the plugin has three listed parts: one connector and two skills.